**Q: The meeting password option is `passWord` everywhere in the Zoom Meeting SDK for Web, right? I was about to copy it from my Client View code into a Component View join call.**

It is not the same in both. Client View, the full-page UI, spells the parameter `passWord` with a capital W. Component View, the embeddable UI, spells it `password` in all lowercase. The Component View skill in the partner-built Zoom plugin lists this difference in its comparison of the two views and flags the lowercase spelling in its join example:

```javascript
await client.join({
  signature: signature,
  sdkKey: sdkKey,
  meetingNumber: meetingNumber,
  userName: userName,
  password: password,  // lowercase!
  userEmail: userEmail,
});
```